The verdict timeout in Inference hooks sets how long a Claude Enterprise organization's AI security server may take to evaluate a request and respond. The organization configures it, and the default is 5 seconds. Within that window the server returns a verdict, a small JSON object. This one lets inference proceed:

```json
{"action": "allow"}
```

A deny verdict rejects the request instead and supplies the user-facing reason in its `deny_reason` field.